An on-call engineer for a mobile game's quest-dialogue tool opens the alert log and finds forty lines that read "Claude call failed". Studios pay for their own usage, and nothing shows whether a studio ran out of money or only just connected.

When `/v1/messages` refuses a request billed to a customer through Linked billing (beta, Claude API), the reason is in `error.details.error_code`. Logging that field separates the cases. The codes include:

- `user_profile_billing_not_authorized`, which can appear during the roughly 10 seconds a new connection takes to work
- `user_profile_not_billable`, which can mean the studio's organization can't be billed, for example because it has no billing set up
- `linked_organization_spend_limit_reached`, for a reached cap on spend through the app, a reached monthly spend limit, or no credit that can pay

Other causes exist too, so keep a default branch.